`mcpsdk.NewClient` and `mcpClient.Connect` set up the link to an MCP server whose tools will be handed to the beta tool runner in the Claude API Go SDK. Here `mcpsdk` is the import alias for the MCP Go SDK. `NewClient` takes an `Implementation` with the app's name and version, and `Connect` returns a session over a `CommandTransport` that holds the server command.

```go
import mcpsdk "github.com/modelcontextprotocol/go-sdk/mcp"

mcpClient := mcpsdk.NewClient(&mcpsdk.Implementation{Name: "my-app", Version: "1.0.0"}, nil)
session, err := mcpClient.Connect(ctx, &mcpsdk.CommandTransport{Command: exec.Command("mcp-server")}, nil)
```